# Annotated listing: the minimal agent and session, line by line

The TypeScript listing below creates a Claude Managed Agents agent (a reusable, versioned configuration) and starts a session with it. It assumes an existing `client` and `environment`.

```typescript
const agent = await client.beta.agents.create({
  name: "Coding Assistant",
  model: "claude-opus-5-6",
  tools: [                                                        // (A)
    {
      type: "agent_toolset_20260401",
      default_config: { enabled: true, permission_policy: { type: "auto" } }, // (B)
      configs: [                                                  // (C)
        { name: "web_fetch", enabled: false },
        { name: "web_search", enabled: false },
      ],
    },
  ],
});

const session = await client.beta.sessions.create({
  agent: { type: "agent", id: agent.id, version: agent.version },
  environment_id: environment.id,
  async_tools: { type: "enabled" },
});
console.log(session.id, session.status);                          // (D)
```

**(A)** The agent toolset is one entry of the `tools` array, identified by `type: "agent_toolset_20260401"`.

**(B)** `default_config` enables the toolset and chooses the `auto` permission policy. Under `auto`, a tool call can pause until your application answers it from the loop that streams session events. An unwatched run answers `deny`, and a blanket `allow` for every paused call is never acceptable.

**(C)** Each `configs` item picks one tool by `name` and sets `enabled`. Both web tools are off here. Flip one to `true` only if the job, as described, needs the web; general-purpose and open-ended jobs stay off.

**(D)** The returned session exposes `id` and `status`. Its trace is at `https://platform.claude.com/workspaces/default/agents/sessions/${session.id}`, where `default` is replaced by your workspace ID if the API key is not in the Default workspace.

The two calls appear together for readability. In production, `agents.create` runs during setup, outside the request path.